`anthropic_rbac_role` is a data source in the Anthropic Terraform provider, which is in public beta and installs from the source address `anthropics/anthropic`. The data source looks up a single RBAC (role-based access control) Role. It takes exactly one required argument, `rbac_role_id`, a String holding the ID of the RBAC Role to read. Every other attribute in its schema is read-only. Because the provider is beta pre-release software, Anthropic notes that breaking changes may require updates to a configuration.